Debugging sessions with Claude tend to swallow Hyun-woo's day, and the backend developer would like a tap on the shoulder once he has been at it long enough. A break reminder does this: Claude nudges him after a daily amount of time that he selects. Setup takes two steps in Claude on the web or Claude Desktop:

1. Open Settings > Wellbeing, or Settings > Time and focus in the older Settings layout.
2. Under Break reminders, use the dropdowns to choose how much daily time with Claude should pass before the nudge.

The setting then applies on the web, Claude Desktop, and Claude Mobile. It is not a hard lock, so Hyun-woo can carry on when a fix is close. Break reminders are in beta on Free, Pro, Max, and Ultra plans.